**Q: I want only Claude Academy enrollments changed within a date window. Will the lower bound be exact?**

Not quite. The Claude API's beta List Academy Enrollments endpoint (Claude Enterprise organizations only, excluding those with HIPAA readiness enabled) offers four filters: `updated_at[gt]`, `updated_at[gte]`, `updated_at[lt]` and `updated_at[lte]`. Each takes an RFC 3339 timestamp, and you can combine them into a window. Set `order_by=updated_at` as well.

The two lower-bound filters, `[gte]` and `[gt]`, also return enrollments updated slightly before your timestamp. If you need a strict cutoff, compare `updated_at` yourself.

```bash
curl -G https://api.anthropic.com/v1/organizations/academy/enrollments \
    -H 'anthropic-version: 2026-10-21' \
    -H "Authorization: Bearer $ANTHROPIC_API_KEY" \
    -d order_by=updated_at \
    --data-urlencode 'updated_at[gte]=2026-12-01T00:00:00Z' \
    --data-urlencode 'updated_at[lt]=2026-12-08T00:00:00Z'
```